**The file ID in an Agent Skills response**

A file ID is the identifier that links a Claude Messages API response to a document produced by an Agent Skill, such as a deck made by the pre-built PowerPoint Skill. The document is created in the code execution container and saved there as a file. The response carries a file reference that includes the ID. An application extracts that ID and passes it to the Files API to download the document. In the Python SDK, the download call is:

```python
file_content = client.files.download(file_id=file_id)
```